**Proxy auth on a Claude Code self-hosted runner: command flag or file flag?**

It depends on how your `Proxy-Authorization` token gets produced.

If you generate the token on demand, use `--proxy-authorization-command <command>`. The runner executes that shell command, trims its stdout, and sends the result as the header value, so the command should print the whole value, for example `Bearer <token>`.

If a separate process keeps a token fresh by rewriting it in place, use `--proxy-authorization-file <path>`. The runner reads that file and uses the trimmed contents as the header value.

Both flags require Claude Code v2.1.238 or later and a proxy URL in `HTTPS_PROXY` or `HTTP_PROXY`. Self-hosted environments are in public beta for Team and Enterprise plans.